Before Zapier is offered to a small business owner during onboarding, Claude is supposed to have looked in the native connector directory, an order that comes from the `build-connector` skill's own Step 2. Running that skill also waits on the owner's choice and is never a default action; in the sample, the owner says "Let's just do ServiceTrade" first. Anthropic's Small Business plugin lists these two requirements in the pass criteria for Branch C of its `smb-onboard` example.